A platform engineer wrote a hook to log every file search Claude makes and matched it on the search tool names. It fires on a teammate's Windows laptop, yet stays silent on her Mac.

Claude Code has two search tools: Glob locates files by name pattern, and Grep looks through file contents. Windows includes Glob in the default tool set. On macOS, Linux, and WSL, Claude Code omits both by default, and Claude runs `find` and `grep` through the Bash tool instead. Inside Claude's shell, those commands are embedded builds of `bfs` and `ugrep`. Her hooks and permission rules therefore see these searches as `Bash` calls, not as `Glob` or `Grep`. To log searches on her Mac with the default tools, she needs the hook to match `Bash`.